**Q: Atlassian Rovo needs Dynatrace data. Remote MCP Server rather than the marketplace plugin, right?**

Right. The Dynatrace MCP Server plugin in the Claude marketplace is deprecated and no longer maintained, and its listing directs agent-to-agent use cases to the Dynatrace Remote MCP Server. Atlassian Rovo is one of the two examples it names for that category, the other being GitHub Coding Agent. The Dynatrace Remote MCP Server is found at https://www.dynatrace.com/hub/detail/dynatrace-mcp-server/. Local development gets different advice in the same deprecation notice: people working in tools such as VS Code, Cursor, Claude Code or IntelliJ are told to migrate to Dynatrace-for-AI + dtctl.